**Reading one pixel from a raw Zoom frame**

To read a single pixel at (x, y) from raw Zoom Windows Meeting SDK video, take brightness from the full-size plane and color from the two smaller ones. Brightness uses the row offset `y * width` plus `x`. For the color planes, halve the row, the width and the column, since each U and V sample covers a 2x2 block. This halving is the 2x2 subsampling of the YUV420 (I420) format.

```cpp
// Y value (full resolution)
unsigned char yValue = yBuffer[y * width + x];

// U and V values (subsampled 2x2)
unsigned char uValue = uBuffer[(y/2) * (width/2) + (x/2)];
unsigned char vValue = vBuffer[(y/2) * (width/2) + (x/2)];
```